A genealogy website's lead developer leaves an old desktop switched on over the weekend so that its task scheduler can start a handwriting-recognition news scan each Monday. Twice a power cut has skipped a week.

A Claude Managed Agents deployment, the YAML file that says how an agent is run, can hold the timetable itself in a `schedule` block. The block has three keys: `type`, `expression` and `timezone`. The Field monitor quickstart, an agent that scans software blogs and writes a weekly what-changed brief, fills them in like this:

```yaml
schedule:
  type: cron
  expression: "0 9 * * 1"
  timezone: America/Los_Angeles
```

`type: cron` marks the expression as a cron pattern, and `"0 9 * * 1"` means Mondays at 9:00. That hour is read in the `America/Los_Angeles` zone named on the last line, so the timetable lives with the deployment and the desktop is no longer part of it.